**Type `policy` and the record behind it**

`policy` is the type value for marking end customers, meaning your own customers, who qualify for zero data retention (ZDR) on Claude Platform by meeting eligibility criteria that Anthropic approved in writing. The criteria check that leads to this marking also leaves a record with three entries: which criteria were applied, the date, and the result. Customers who don't meet the criteria get checked against Anthropic's eligibility list as well.